**`SdkTracerProvider`, `SimpleSpanProcessor` and `LoggingSpanExporter` in one Java expression**

`SdkTracerProvider.builder()` assembles an OpenTelemetry tracer provider in Java. Given a `SimpleSpanProcessor` that wraps a `LoggingSpanExporter`, the finished provider prints each span to the console. A span is the record of one traced operation, such as a Claude API call made through the Anthropic Java SDK.

```java
var tracerProvider = SdkTracerProvider.builder()
    .addSpanProcessor(SimpleSpanProcessor.create(LoggingSpanExporter.create()))
    .build();
```

Building the provider is the first step. It still has to be registered before the first SDK call that should be traced.